**We have a handful of Linux workstations alongside our Macs and PCs. There's no registry or plist there, so how do I push Claude Desktop's managed settings?**

Claude Desktop on Linux takes its managed configuration from a file:

```
/etc/claude-desktop/managed-settings.json
```

That path is the Linux counterpart of the Managed Preferences profiles on macOS and the registry policy keys on Windows. Placing the file is only part of the job, since you as the administrator also have to set its ownership and permissions to what Claude Desktop specifies for the Linux configuration file. Include that step in whatever process delivers the file to your workstations.